**Embedding more than 128 documents with VoyageAI in Python**

A collection larger than 128 documents can be embedded by cutting it into slices, embedding each slice with its own call, and joining the returned vectors into a single flat list. The Claude Cookbook's "Classification with Claude" guide does this for the training tickets that it later retrieves as examples for Claude. It uses a `voyageai.Client` and VoyageAI's `voyage-2` model, and the loop lives in `load_data`, a method of the guide's `VectorDB` class. Written outside the class, with `texts` as the list of ticket strings, the pattern is:

```python
import os
import voyageai

client = voyageai.Client(api_key=os.getenv("VOYAGE_API_KEY"))
batch_size = 128
result = [
    client.embed(texts[i : i + batch_size], model="voyage-2").embeddings
    for i in range(0, len(texts), batch_size)
]
embeddings = [embedding for batch in result for embedding in batch]
```